**The `(auto-updated)` label at Claude Code startup**

Seeing `(auto-updated)` once on the startup model line in the terminal can mean Claude Code just switched your saved `claude-fable-5-1` user setting to the `fable` alias. Pro, Max, and Ultra users get this switch on their first run of v2.1.321 or later. Team and Enterprise users see no such label: their switch depends on organization settings, can come at a later startup or not at all, and takes effect the following session. The `/model` command shows them their current model.